An earlier Helm revision isn't a safe fallback if it dates from before you replaced a leaked connect token on a Claude Enterprise MCP tunnel and names the old Kubernetes Secret. That Secret holds the leaked token, so don't roll back to such a revision. Typing the old name back into `values.yaml` is ruled out for the same reason. The setting at stake is `tunnel.connectTokenSecret`, which names the Secret with the tunnel's connect token.